# Timeline of an `smb-onboard` Session: When the Recipe Runs

The `smb-onboard` skill in Anthropic's Small Business plugin combines an interview with a prove-value recipe, a real run on a connected tool. Its checklist fixes when each happens.

**At session start.** If connectors are already active, the recipe matched to the owner's primary headache runs before the interview begins.

**During the interview.** Claude is directed through seven questions: industry and business type, team size, top three headaches, tools already in use, check-in cadence (daily, weekly, or only when asked), website and brand look, and output format. They are asked singly, each full answer is awaited, and a vague answer allows one follow-up and no further drilling.

**The moment the first connector is live.** The prove-value recipe runs immediately, without waiting for the second connector. Selection depends on the connector's category, whichever product fills it, and follows six numbered rungs:

1. Any accounting ledger, or any payments or point-of-sale connector, runs `cash-flow-snapshot`.
2. Any CRM runs `lead-triage`, which ranks the open leads and recommends today's callbacks. Nothing is written back.
3. Any storefront or point-of-sale connector that holds orders and stock runs `inventory-planner`. A payments-only connector with no stock data belongs under rung 1.
4. Any mail connector triggers a search for unread invoice-related emails, and the top 3 are surfaced.
5. Calendar runs `business-pulse`.
6. With Desktop only, Claude walks through Desktop folder setup and creates the recommended structure.